A solo developer building a genealogy research helper is tired of refreshing a page to see whether the agent has paused. Her listener runs on a home server that only her local network can find by name.

Claude Managed Agents webhooks (beta on the Claude API and Claude Platform on AWS) can notify her of such changes, once the listener meets the URL rules: HTTPS, port 443, and a publicly resolvable hostname.

She registers the endpoint in the Claude Console on the Webhooks page, `platform.claude.com/settings/webhooks?workspace=default`. An endpoint belongs to exactly one workspace, so she first selects the right one in the workspace picker. She then lists the `data.type` values that she wants, such as `session.status_idled` and `session.status_terminated`. The endpoint receives only the types that it is subscribed to.